An indie app developer has an idea for smooth joins: save the final frame of one clip as an image and start the next clip from it. QuickDesign's UGC video pipeline, in the anthropics/claude-plugins-community repository, rejects this "last-frame-as-first-frame continuation". Extracting the frame as a PNG is a re-encode, which degrades color and sharpness. Seedance 2.0 i2v, the variant that generates from an input image, then renders new video on top of that degraded frame, so the loss compounds. The pipeline recommends an angle-shifted reference made with nano-banana-2 instead. The developer edits the avatar image with a prompt beginning `Edit @Image1: ...`, states only the change, such as "3/4 side profile from the right", and checks that the face hasn't drifted. That edited image goes to the next `seedance-2.0-r2v` segment through `--reference-image`.